**Sending as yourself, billing someone else**

Once a customer has approved a developer's OAuth app, the developer's server keeps calling the Claude API under an identity of its own and adds a pointer to the customer. The identity is the operator service account. The pointer is the ID of the customer's user profile, a record in the developer's organization that stands for that customer. Anthropic reads the ID to determine who pays. This pairing of sender and named profile is how Linked billing (beta) charges a customer's Claude organization.